**My colleagues use our internal plugin in claude.ai in the browser, not in a terminal. I was told you can only get usage numbers through Claude Code telemetry, so are we out of luck?**

You're not, because claude.ai has its own figures. For a plugin or skill used inside your organization on claude.ai, adoption and activity figures appear on the plugin's page in claude.ai. A skill is a set of instructions that teaches Claude a workflow, and a plugin is the package that people add to Claude, which can contain skills. The OpenTelemetry events you heard about apply to a plugin rolled out to an organization's Claude Code users. Listings in Anthropic's directory are a third case, with figures in the developer portal.